**Team style guide: the standard Claude Fable 5.2 call in our PHP codebase**

New call sites for `claude-fable-5-2` on the Claude API follow one template, built on the Anthropic PHP SDK.

```php
use Anthropic\Client;
use Anthropic\Core\Exceptions\APIStatusException;

$client = new Client();

try {
    $message = $client->beta->messages->create(
        model: 'claude-fable-5-2',
        maxTokens: 16000,
        messages: [['role' => 'user', 'content' => $question]],
        fallbacks: [['model' => 'claude-opus-4-8']],
        betas: ['server-side-fallback-2026-07-01'],
    );
} catch (APIStatusException $e) {
    $label = match ($e->type?->value) {
        'rate_limit_error' => 'rate limited',
        'overloaded_error' => 'overloaded',
        default => 'other API error',
    };
    echo "Request failed: {$label}\n";
}
```

**Rule 1: opt in to server-side fallbacks.** A fallback is a second model that handles a request after the first one refuses it. Including it is the recommended default for fresh Claude Fable 5.2 code, so leaving it out needs a stated reason.

**Rule 2: use the beta namespace.** The feature is in beta, and `fallbacks` belongs on `$client->beta->messages->create()`.

**Rule 3: put the header in `betas`.** The beta header `server-side-fallback-2026-07-01` is passed through the `betas` named argument as an array entry, on the same call as `fallbacks`.

**Rule 4: classify errors by type.** The `->type` property on `APIStatusException` exists so that code can distinguish one API error from another. Branch on it.

**Rule 5: read the type with the nullsafe operator.** Write `$e->type?->value` to obtain the string. The two types in the template are examples, so every `match` keeps a `default` arm, which also covers a null result.